**Recipe: a Python helper that shows reasoning and remembers it**

*Use this for* a multi-turn assistant on Claude Opus 5.6 in which each reply prints a summary of Claude's thinking (its reasoning before the answer) and later turns build on that thinking.

```python
client = anthropic.Anthropic()
messages = []

def ask(question):
    messages.append({"role": "user", "content": question})
    response = client.messages.create(
        model="claude-opus-5-6",
        max_tokens=16000,
        thinking={"type": "adaptive", "display": "summarized"},
        messages=messages,
    )
    for block in response.content:
        match block.type:
            case "thinking":
                print(f"Thinking: {block.thinking}\n")
            case "text":
                print(f"Answer: {block.text}")
    messages.append({"role": "assistant", "content": response.content})

ask("Three shifts share 40 hours in a 2:3:5 ratio. How long is each?")
ask("What changes if the total drops to 30 hours?")
```

*Reading the reply.* The `match` statement sorts blocks by type. The `"thinking"` case prints the summary from `block.thinking`, and the `"text"` case prints the answer from `block.text`.

*Storing the reply.* The last line of `ask` saves all of `response.content`, not only the answer text. Claude retains its earlier reasoning because the thinking blocks return with the next Messages API request. Don't trim or rewrite them, and don't filter out empty ones. If you extend the helper with tools, the blocks become mandatory in any request that returns tool results.

*Handling an unusual turn.* One question in a session may be much harder or much simpler than the rest. You can steer thinking from the prompt for that single turn, which here means through the wording of `question`, and leave the request settings as they are.